**How long should I wait after a `rate_limit_error`?**

*My script creates sessions in a tight loop against Claude Managed Agents and started getting 429s. I was going to hardcode a sleep.*

The response can tell you more than a hardcoded guess. On Managed Agents endpoints (beta), HTTP 429 with the error type `rate_limit_error` means too many requests were sent, and the rate limit headers indicate retry timing. Check those headers and schedule the retry from them.

For context on what a loop like yours can hit, Managed Agents endpoints have per-organization requests-per-minute limits that are separate from Messages API token limits. Model inference inside a session still draws from your organization's standard input and output tokens-per-minute (ITPM/OTPM) limits.